**I figured port 8080 on the MCP tunnel proxy must be a TLS listener, since I configured a cert and key. Why is cloudflared pointed at `http://localhost:8080`?**

The listener itself isn't TLS. In the MCP tunnel stack for Claude Platform (research preview), the proxy accepts plain WebSocket connections on `:8080`. Your certificates are used one layer further in: a TLS handshake, called inner TLS, takes place inside the WebSocket stream.

That handshake uses the server certificate and key set under `tls` in the proxy config, `/data/tls.crt` and `/data/tls.key` in the Docker Compose reference setup. Anthropic checks the inner handshake against the CA registered for your tunnel in the Claude Console. In the manual install, you sign the server certificate with your own CA and register that CA yourself.